**Everyone lost access after an office-network rule**

On Monday, Petra, network administrator at a brewery, limited Microsoft 365 sign-ins to the office network and VPN. Now Claude can't reach Outlook or Teams for anyone, including staff sitting at headquarters.

Location and network restrictions in Microsoft Conditional Access are not supported for Claude's Microsoft 365 connector. After a member connects, Claude's servers make the requests, and in Anthropic's testing those server-side requests always appear to come from Anthropic's IP ranges, wherever the member is. A policy that limits sign-ins to a company network or VPN therefore blocks the connector for every member. The same applies to sign-in frequency policies. Asking staff to join the VPN won't help; Petra can instead exclude Anthropic's IP ranges from the policy.